# Code review: a packaging script for a Claude custom skill

The change under review packages a custom skill (a folder holding `SKILL.md` and `scripts/`) for upload to Claude. The skill lives in a plugin, at `my-plugin/skills/my-skill/`.

```bash
cd my-plugin/skills/my-skill
zip -r ../my-skill.zip .
```

**Blocking: wrong archive shape.** Zipping from inside the folder captures its contents only. The skill directory has to be the ZIP's top level, giving `my-skill/SKILL.md` and `my-skill/scripts/`. You can see the defect with `unzip -l`, which will show `SKILL.md` with no `my-skill/` prefix. The remedy is to zip again from the parent folder.

**Blocking: name check.** Please confirm before zipping that the directory name equals the `name` field in the `SKILL.md` frontmatter.

**Suggestion: validate first.** Since this skill is inside a plugin folder, `claude plugin validate` can parse each skill's frontmatter. It reports a `SKILL.md` whose frontmatter doesn't parse and prints `✔ Validation passed` for a plugin that passes.

Proposed version, started from the folder that contains `my-plugin`:

```bash
claude plugin validate ./my-plugin
cd my-plugin/skills
zip -r my-skill.zip my-skill/
unzip -l my-skill.zip
```

**Checks outside the script.** Validating frontmatter is one of four things to do before uploading. The other three are reading `SKILL.md` for clarity, making sure the `description` accurately says when Claude should use the skill, and confirming that every file the skill references exists. Please note in the pull request that these were done.